A tutoring startup's agent holds long, tool-heavy conversations with students. Its developer wrote her own Python routine that trims old turns when a conversation grows, and she would like to know what the SDK offers in its place.

The feature to look at is compaction, and the Anthropic Python SDK added two pieces of it in consecutive releases. Version 1.6.0 (2026-09-15) added a compaction parameter and signed compaction blocks, in beta. Version 1.7.0 (2026-09-18) added `compact_before_next_turn()` to the tool runner.

Which version she needs depends on how the agent is built. The compaction parameter and signed blocks call for 1.6.0 or later. Her agent uses the tool runner, so calling `compact_before_next_turn()` on it requires 1.7.0 or later. The 1.6.0 additions were released as beta, which she should weigh before deleting her own routine.